A regional office of an engineering firm runs its own Slack space, and its IT contact wants to know which Claude options the office has chosen for itself and which follow company-wide choices. Get Slack Workspace in Anthropic's beta Organization API returns one workspace along with its Claude Tag settings:

```
GET /v1/organizations/claude_tag/slack_workspaces/{id}
```

Called plainly, it fills `settings` with what the workspace itself stores. Any setting shown as null is not set on the workspace and is inherited. Adding `include_inherited=true` gives the other view: `settings` then holds what applies in the workspace once the organization's Slack defaults are taken into account. He uses the first form to see the office's own choices and the second to see the end result.